**Authorization actions in self-hosted Claude Managed Agents 0.20.0**

A self-hosted deployment can control access with the built-in roles, or it can hand the decision to your own authorization service, also called a policy engine. Such a service holds rules that allow or deny actions by name. This passage concerns only deployments that use their own service.

Release 0.20.0 changes the action names: some are renamed, and others are divided into narrower actions. The danger lies in deny rules. A rule that blocks an action under its old name has no effect on the new name, so callers can gain access with no error to signal it. Pattern rules carry a similar risk. A rule that permits every `list` action, for instance, lets people read one another's memories in 0.20.0.

The service is therefore updated before the servers are upgraded. The operator finds the table of names by searching the documentation in the new release's archive for `authorizer@v1`, adds the new names to rules and grants, and reviews each rule that matches by pattern. The old names stay in the rules for as long as a rollback remains possible, because the old release still uses them.

One setting moves with the release:

```text
old release:  auth.server/authorizer@v1
0.20.0:       auth.server/authorizer@v2
```

The edit belongs in the new release's settings only (`server.config` on Kubernetes). Release 0.20.0 refuses to start with `@v1`, and the old release accepts nothing other than `@v1`. A service or proxy that inspects the `X-Cma-Extension-Interface` header should be configured to accept both versions.